# Addressing a Skill Version for Deletion in the Claude API

A skill in the Claude API can have versions, and the Delete Skill Version endpoint removes one of them. The request uses the HTTP method `DELETE`, and two path parameters name the target:

```
DELETE /v1/skills/{skill_id}/versions/{version}
```

**The skill.** The first parameter, `skill_id`, is a string that uniquely identifies the skill. The format and length of these IDs may change over time, so a client should pass the value along as it received it and avoid building assumptions about its shape into the code.

**The version.** The second parameter, `version`, is also a string. It normally identifies the skill version by its version ID. A Skill Version's id is the unique identifier of that version, and it has two jobs: it addresses the version in paths such as the one above, and it pins the version in references.

One exception changes what belongs in the `version` position. When a request carries the `skills-2025-10-02` beta header, versions are addressed by their Unix epoch timestamp, for example "1759178010641129", in place of the version ID.

| Request | Value of `version` |
|---|---|
| Without the `skills-2025-10-02` beta header | The version ID |
| With the `skills-2025-10-02` beta header | The Unix epoch timestamp of the version |

**The headers.** Delete Skill Version accepts two header parameters, `anthropic-version` and `anthropic-workspace-id`. Each takes a string, and each is optional.